**Cache writes and cache reads in Claude prompt caching**

Claude prompt caching works in two steps, a write and a read. The initial request writes to the cache: Claude processes the content and saves the resulting work. Follow-up requests read from the cache: Claude picks up the previously processed work and does not process that content again. A read happens only if the follow-up request's content matches the original exactly, up to and including the cache breakpoint, which is the marker that a developer places on a block to say where the cached portion ends.